`role_type` is the claim in a Zoom Video SDK JWT that sets the role of the joining user. The Zoom plugin's Session Join Pattern guide gives two values: 0 for participant and 1 for host. Both of the guide's token generators default to 1, so a caller who omits the argument gets a host token:

```python
def generate_video_sdk_jwt(sdk_key, sdk_secret, session_name, role_type=1, session_key="", user_identity=""):
```

```javascript
function generateVideoSDKJWT(sdkKey, sdkSecret, sessionName, roleType = 1) {
```